**Q: A teammate told me `plugins.shares` in the Anthropic Python SDK can add and revoke shares for a plugin. I only see one method there. Am I missing something?**

You aren't missing anything. In the Anthropic Python SDK, the only method for plugin shares is the beta `client.beta.organization.plugins.shares.list(plugin_id, **params)`. It reads the shares of one organization plugin by calling GET /v1/organizations/plugins/{plugin_id}/shares, and it returns `SyncPageCursor[BetaPluginShare]`. The plugin's ID is the first argument. The `shares` resource has no method for creating, updating or removing a share, so a script built on it can list shares but not alter them.

```python
shares = client.beta.organization.plugins.shares.list(plugin_id)
# SyncPageCursor[BetaPluginShare]
```